Say a customer lookup tool was set up for Claude to call only from code, so `"direct"` is missing from its `allowed_callers` field, and a later edit names that tool in `tool_choice`. The two settings conflict. One way out is to stop naming the tool in `tool_choice`, leaving the call to Claude's script; the other is to include `"direct"` among its allowed callers. Until one of them is applied, programmatic tool calling on the Claude API (code execution tool `code_execution_20260120` or later) rejects the request with an `invalid_request_error`.